A supervising attorney reads many student memos and wants to know where to look for the intake decision and where the research to-do list sits.

The Case Analysis Memo template in the memo skill of Anthropic's claude-for-legal legal-clinic plugin follows a fixed order. After a heading with client, matter, date, student and professor comes the Bottom line:

```
[Take the case / Decline because X / Need more info on Y — next step is Z]
```

Issues Presented follows, each issue written as a question. Every issue then gets its own block of Rule, Application and Conclusion. After those blocks come Strengths, Weaknesses, Open Questions and a Research gaps summary. The attorney finds the take, decline or need-more-information line near the top, and the collected research tasks after the open questions.